**I only care about the per-person spend caps. Can I filter the list, or do I have to download everything?**

You can filter. The Claude API's beta endpoint `GET /v1/organizations/spend_limits` accepts an optional `scope_type[]` query parameter that returns only limits with the scope types you name. A scope type is the kind of thing a limit applies to, and for individual people that is `user`. The accepted values are `organization`, `organization_service`, `rbac_group`, `seat_tier`, `usage_tier`, `user` and `workspace`, and the array holds at most 100 items. Leaving the parameter out returns all limits.

Asking for a scope type that doesn't apply to your organization produces a 400 error. Send `anthropic-beta: spend-limit-reads-2026-09-26` with the request; for Claude Console organizations, listing is an early access preview requested through your Anthropic account team.